**When the Managed Agents server finds a tool call safe, or cannot decide**

A tool invocation that the Claude Managed Agents (beta) server considers safe needs no client approval, and its judgement is recorded with type `allow`. One that the server could not judge and holds for the client to approve is recorded with type `ask`, along with a `reason_code` whose current value is "indeterminate". Both judgements sit in the `evaluated_permission` object nested inside the tool use event's `evaluation`, and they appear when the resolved permission policy is `auto`.

```json
{"evaluation": {"type": "auto", "evaluated_permission": {"type": "allow"}}}
```